**Q: A tool I'm reviewing sets `"x-mcp-header": "Method"`. Surely that clobbers the `Mcp-Method` header and has to be refused?**

It is allowed, and nothing gets overwritten. Under MCP SEP-2243 (created 2026-02-04), `x-mcp-header` exposes a tool parameter as an HTTP header on the Streamable HTTP transport, and the header is named `Mcp-Param-{Name}`. So `"x-mcp-header": "Method"` produces `Mcp-Param-Method`, not `Mcp-Method`. The standard `Mcp-Method` header, which mirrors the JSON-RPC `method` field, remains a separate header. The conformance tests list a name matching a standard header as an allowed case, so that match is no reason for a client to reject the tool. The proposal is Final and preserved as accepted; later changes appear in the current specification.